**`max_content_tokens` and `user_location`: one tool each**

`max_content_tokens` belongs to `web_fetch` alone. It must be a positive integer, and it caps the fetched page content included in the context. `user_location` belongs to `web_search` alone and localizes results, using the fields of the Messages API `user_location` parameter. These Python `configs` entries for Claude Managed Agents (beta header `managed-agents-2026-04-01`) set both:

```python
"configs": [
    {
        "name": "web_search",
        "user_location": {
            "type": "approximate",
            "country": "US",
            "timezone": "America/Los_Angeles",
        },
    },
    {"name": "web_fetch", "max_content_tokens": 50_000},
]
```